The cache-read rate is the price the Claude API charges for input tokens that are served from the prompt cache. It is a small fraction of the base input price. That fraction differs from one model to another, so no single cache-read figure is valid for every Claude model. A calculation of caching savings should use the rate of the specific model the workload runs on, as listed on Anthropic's Pricing page.